At his previous job, Paolo got automated comments from Claude on his pull requests. His new employer, a game studio, keeps its code on a GitHub instance it hosts itself, and pull requests wait a day or two for a human to look at them. He wonders whether the automated reviews exist outside github.com.

They do. Code Review, the Claude Code feature that reviews pull requests automatically, supports GitHub Enterprise Server (GHES) and delivers the same automated PR reviews as on github.com. GHES support is available for Team and Enterprise plans.

An Owner first connects the GHES instance and installs the resulting GitHub App on the repositories. The last step of the admin setup is to go to **Organization settings > Claude Ship** and enable Code Review for the GHES repositories, using the same configuration as for github.com.